A team lead named Hana has ten minutes before a planning meeting and needs to say whether a rewritten search function for her Claude agent is doing better than the old one. She doesn't want to read every transcript; she wants a few headline numbers.

The report produced by the Claude Cookbook "Tool evaluation" notebook (Python, published September 10, 2025) opens with such a summary. Its `REPORT_HEADER` template lists four metrics: accuracy, written as correct over total with a percentage; average task duration in seconds; average tool calls per task; and total tool calls across the run.

```python
- **Accuracy**: {correct}/{total} ({accuracy:.1f}%)
- **Average Task Duration**: {average_duration_s:.2f}s
- **Average Tool Calls per Task**: {average_tool_calls:.2f}
- **Total Tool Calls**: {total_tool_calls}
```

Hana can run the evaluation once with each version of the function and set the two headers side by side.